A platform that already agreed to Anthropic's terms for zero data retention (ZDR) might expect to have nothing more to accept when its customers start applying to Anthropic for Enterprise Frontier Safeguards (EFS). One agreement is still outstanding. As it sets up its organization on Claude Platform for customers who apply directly, the platform also has to accept the EFS terms.